**What do Platinum, Gold, Silver and Bronze mean in Candid results?**

*Claude keeps showing these metal labels next to nonprofits when I use the Candid connector. What's the difference, and is Gold the top?*

Those labels are Candid's seals of transparency, and Platinum is the most comprehensive level, not Gold. The four levels are:

- **Platinum:** the most comprehensive information, including impact metrics
- **Gold:** detailed financials and demographics
- **Silver:** program information and organizational details
- **Bronze:** basic core organization information

Claude can filter on seals through the Candid connector, so you can name a level in your request, for example "Healthcare nonprofits in Texas with Platinum transparency seals." The connector is in beta and available to paid Claude plan users.